The `anthropic-version` header goes on every request to the Safety Cases API, the beta part of the Compliance API that lists, reads, and responds to Safety Cases. The rule covers all three supported platforms: the Claude API, Claude Platform on AWS, and Claude Models on Google Cloud (Anthropic managed). It applies equally to a request that lists cases at `/v1/compliance/review/cases` and to one that sends a response.